**Outer mTLS and inner TLS: the two named encryption layers of an MCP tunnel**

A request that crosses an MCP tunnel meets TLS twice, with different endpoints each time. MCP tunnels on Claude Platform (in research preview, available after an access request) deliver requests from Anthropic's back end to MCP servers in a private network, using Cloudflare's network as transport.

The first layer is outer mTLS. It covers the hop from Anthropic's back end to the tunnel edge, the Cloudflare servers where the tunnel runs. From the edge, the request travels over a connection already opened by cloudflared, the connector container in your network. cloudflared forwards it on `localhost:8080` to the proxy, the second container, which chooses an upstream MCP server by hostname. The reply follows the identical route backward.

The second layer, inner TLS, is a separate handshake carried within the tunnel's plaintext WebSocket stream. Its endpoints are Anthropic's back end and your proxy, so it spans every hop between them. During the handshake the proxy presents a server certificate signed by a certificate authority that you registered on the tunnel. The private key is held only by you, and therefore the transport provider has no way to read the request or response payloads.

| Point on the path | What it sees of the MCP payload |
| --- | --- |
| Tunnel edge | Ciphertext only |
| cloudflared | Ciphertext only |
| Proxy | Readable payload, since inner TLS ends here |

One consequence is easy to miss: cloudflared runs inside your network yet cannot read the traffic that it relays. Within your network, an MCP request first becomes readable at the proxy.